Workload authorization grants belong to the vaults feature of Claude Managed Agents, where vaults are stores of per-user credentials for third-party services. A grant serves a specific case: the agent calls an OAuth-protected MCP server as itself. Each grant is signed and short-lived, and as a result you have no secret to store for that access.